A freelance developer, Lena, tidied her Claude Code settings and left an empty placeholder for the approved tool servers, planning to fill it in later. Every server she had added stopped loading.

In Claude Code, an unset `allowedMcpServers` and an empty one mean different things. The setting allowlists the MCP servers users can add, and it is unset by default. In that state, the `deniedMcpServers` blocklist and other MCP restrictions decide which servers are blocked. An empty merged list, by contrast, blocks every server users add. Lena had written this, and no other settings file contributed an entry:

```json
{
  "allowedMcpServers": []
}
```

She can remove the key to return to the default, or add entries for the servers she wants. The blocklist works differently: an empty `deniedMcpServers` array blocks nothing.